**One runbook for S3 and GCS activation failures?**

Question: We run buckets on both clouds. Can "fix it and resend" be our single procedure when External Storage activation fails a check?

Answer: Write two branches, because the clouds differ for customer-owned storage in Enterprise Frontier Safeguards (beta). On Amazon S3, the Admin API's `error.details.failed_checks` lists objects with `check`, `role` and `message`. Fix every problem listed and call activate again. The `already_registered` check is the exception, with a fix of its own. On Google Cloud Storage, do what each `message` in `failed_checks` says. If you applied the setup again, wait 10 minutes before sending the request again. When a `message` tells you to create new External Storage, activate the new one instead of the original.